# When a new Claude model arrives after your server's release

A self-hosted Claude Managed Agents server ships at a fixed point in time, while models keep coming out. This passage follows what governs model availability and naming on the cloud providers. The provider is the value of `inference.provider`: `anthropic` by default, or `bedrock`, `vertex`, `foundry`, or `gateway`.

On `bedrock`, the server can learn about models from Amazon Bedrock itself. With `inference.list_models` (`CMA_INFERENCE__LIST_MODELS`) left at `true`, it reads Bedrock's lists of Claude models, and agents can then use a model released later than the server.

The ID that reaches Bedrock starts with `inference.model_id_prefix` (`CMA_INFERENCE__MODEL_ID_PREFIX`). Its default depends on `inference.api` (`CMA_INFERENCE__API`), the Bedrock API that carries the calls, and so do the permissions of the server's AWS role:

| `inference.api` | Default prefix | Role needs |
| --- | --- | --- |
| `invoke_model` (default) | `us.anthropic.` | `bedrock:InvokeModel`, `bedrock:InvokeModelWithResponseStream` |
| `messages` (Claude in Amazon Bedrock, `bedrock-mantle`) | `anthropic.` | `bedrock-mantle:CreateInference` |

Where a provider expects a particular ID, `inference.model_id_overrides` maps a model ID to that exact ID. It has no environment variable and goes in the settings file. On `foundry`, the mapped value is a deployment name:

```yaml
inference:
  provider: foundry
  model_id_overrides:
    "<model-id>": "<deployment-name>"
```

The scopes differ. Overrides work with `bedrock`, `vertex`, and `foundry`, whereas the model lists, the prefix, and the API choice belong to `bedrock` alone. Other settings have limits of their own: `inference.region` is for `bedrock` and `vertex`, `inference.project_id` for `vertex`, and `inference.model_fallback` for `anthropic`.